Once you trust where a Claude Code task is heading, confirming each diff by hand may no longer be worthwhile. Pressing Shift+Tab (the exact shortcut can differ slightly across terminals and IDEs) reaches a mode in which file edits are approved automatically until the session ends. Claude keeps asking before other actions, shell commands among them. That mode is called Accept Edits mode.